**`tool_use_id`: the link between a Claude tool call and its answer**

`tool_use_id` is the `tool_result` field that holds the unique `id` of the `tool_use` block being answered in the Claude API. A call such as this one:

```json
{
  "type": "tool_use",
  "id": "toolu_01A09q90qw90lq917835lq9",
  "name": "get_weather",
  "input": { "location": "San Francisco, CA", "unit": "celsius" }
}
```

is answered with `"tool_use_id": "toolu_01A09q90qw90lq917835lq9"`. The block's other fields drive execution: `name` selects the tool, and `input`, an object conforming to the tool's `input_schema`, is passed to it.